The maintainer of a library's book recommendation service notices that an old bookmark to console.anthropic.com now opens platform.claude.com. Worried that the rename reaches into code, she opens a ticket to change endpoints and environment variables.

The ticket can be closed. On September 16, 2025, Anthropic unified its developer offerings under the Claude brand, and API endpoints, headers, environment variables, and SDKs all stayed the same, so existing integrations kept working without changes. What changed were names and web addresses. Anthropic Console became Claude Console at platform.claude.com, and console.anthropic.com has redirected there automatically since January 12, 2026. Anthropic Docs became Claude Docs. The Anthropic Help Center at support.anthropic.com became the Claude Help Center at support.claude.com. Her bookmarks may deserve an update, while the recommendation service's code does not need one.